The asset-comps writing style guide in Anthropic's anthropics/life-sciences repository asks that a clinical trial reference include the NCT number, the trial's ClinicalTrials.gov identifier, as a clickable link, plus the trial name or acronym if one is available:

```markdown
Phase 3 [[TRIAL] trial (<NCT ID>)](https://clinicaltrials.gov/study/<NCT ID>)
```

For trial results, the link goes to the publication if the results are published, to ClinicalTrials.gov if they are posted there, and to a company press release if nothing else reports them.